**Cheat sheet: lifecycle families in the Claude Compliance API feed**

Many activity types returned by `GET /v1/compliance/activities` come in families that mark an object's start, change and end. The verbs vary, so copy the names exactly into the `activity_types[]` filter.

| Object | Start | Change | End |
|---|---|---|---|
| Claude.ai chat | `claude_chat_created` | `claude_chat_updated` | `claude_chat_deleted` |
| Chat sync source | `claude_chat_sync_source_created` | `claude_chat_sync_source_updated` | `claude_chat_sync_source_deleted` |
| Claude Code Review repository | `claude_code_review_repository_added` | `claude_code_review_repository_updated` | `claude_code_review_repository_removed` |
| Claude Code self-hosted runner pool | `claude_code_runner_pool_created` | `claude_code_runner_pool_updated` | `claude_code_runner_pool_deleted` |

**Chats.** `claude_chat_updated` is for metadata such as the name or model. Settings and tags have their own types, `claude_chat_settings_updated` and `claude_chat_tags_updated`. Views are `claude_chat_viewed`. A denied user produces `claude_chat_access_failed`, and a failed delete request produces `claude_chat_deletion_failed`.

**Sync sources.** A sync source brings external content into Claude chats. The three types mean it was connected, reconfigured or disconnected.

**Claude Code Review.** Repositories use "added" and "removed" where the other families use "created" and "deleted". Enabling or disabling the configuration for an org is `claude_code_review_config_updated`. An admin enrolling the organization in a promotion, such as by claiming promotional credits, is `claude_code_review_promo_enrolled`.

**Runner pools.** Admin actions on a queued session fall outside the three pool types. `claude_code_runner_pool_session_queue_updated` covers a session being requeued onto a different runner, dismissed from the queue, or re-admitted for another attempt at provisioning a runner.